A translation-memory tool for a manga publisher works with one credential, and its developer wants the same code to serve a second imprint whose resources live in another project area. Requests made with the existing credential can't reach them.

How a Claude API request picks its workspace depends on the scope of the Developer API key, which is either one workspace or the organization. A key scoped to a workspace can only access resources within that workspace, which explains the symptom. With a key scoped to the organization, the code chooses the workspace by sending a workspace ID header on each request.

The developer can thus keep one workspace-scoped key per imprint, or use an organization-scoped key and set the header every time. If the existing key is scoped to the organization's default workspace, its `scope` field carries that workspace's `wrkspc_` ID.